**Billing authority rests with a single identity**

Exactly one account can charge Claude usage to the customers who have linked your product through Linked billing (a beta feature of Claude Platform). That account does not belong to a person. Your back end makes its Claude API calls as a non-human member of your Claude organization, called a service account. The right to bill linked customers goes only to the one you pick as the OAuth app's operator, known as the operator service account.